**Which of these Keycloak setup steps are just hardening that I can postpone?**

*Proof of concept with self-hosted Claude Managed Agents. A dedicated realm, a claim policy and a user per agent feel like a lot.*

None of them can wait. A self-hosted deployment signs workload authorization grants, and Keycloak exchanges them for tokens, but it leaves three parts of a grant unchecked. The steps that look like extras are the replacements:

| Unchecked by Keycloak | Substitute |
| --- | --- |
| `resource` | A realm dedicated to one deployment's agents and one MCP server with one tenant |
| `typ` | A required `platform` claim, limited to `managed_agents` |
| `agent_id` | A separate Keycloak user for each agent and subagent |

The setup steps make up for those missing checks, so complete every one of them.